**Q: How mature are the official MCP extensions? I'm looking at apps, auth, skills, tasks and server card, and I can't tell which ones are settled.**

SEP-3392 (Extension Lifecycle), a Model Context Protocol process proposal created 2026-09-25 and now Final, assigned each existing repository a stage. `ext-apps` and `ext-auth` were classified as Stable, with specifications in `specification/stable/`. `ext-skills`, `ext-tasks` and `ext-server-card` were classified as Beta, with specifications in `specification/beta/`. A Beta extension may still make breaking changes, while a Stable one changes only with a new core protocol revision. All five repositories kept their names, so the stage shows in the directory path. These are the stages assigned at finalization, and the extensions page on the MCP website lists each extension with its stage.